**Channel notes in Claude Tag**

Channel notes are one of the two kinds of memory notes in Claude Tag, the other being workspace notes. A channel note belongs to a single channel, and Claude uses it in later threads in that channel only. Every public channel has its own set of channel notes, and so does every private channel. A DM (direct message) has its own notes as well, and those are for that user alone.